**No automatic fallback to a cloud machine's identity**

An administrator might expect a cloud workstation with an attached identity to need no setup for SSH remote sessions in Claude Desktop on third-party (3P). That expectation is wrong for configurations that rely on an AWS or Google sign-in on a Linux or macOS host (Claude Desktop 20.12914.0 or later). If a fitting AWS profile or Google credentials file is missing from the machine, Claude Code leaves the host's instance role or service account unused rather than switching to it.